**Max plan. Want new tasks to run locally only. Options?**

Use Claude Code in the desktop app. It runs on your computer and keeps your folders and history there.

Claude Cowork doesn't fit this need for new work on Pro, Max, or Ultra plans. On October 6, 2026, new Cowork tasks on those plans moved to the cloud, meaning Anthropic's servers, and the "Only on your computer" option in Settings > General was removed. No setting lets you choose where a Cowork task runs on these plans. Cowork tasks you started on your computer before that date stayed there so you can finish them.